# The shared core of the shopping agent in Claude Commerce Agents

Anthropic's GitHub repository anthropics/commerce-agents includes a shopping agent, built on Claude, that a business embeds in its app for customers. The agent is defined once and runs on three paths: the Messages API, the Claude Agent SDK and Managed Agents. Everything those three paths agree on sits in one directory, `shopping-agent/core`, which is the Python package `shopping_agent`.

The code that drives a conversation is kept outside the core. The turn loops are in two sibling directories, `runtime-messages-api/` and `runtime-agent-sdk/`, and the server for the hosted path is in a third, `managed-agents/`.

Both the prompt and the tools belong to the shared package. The module `prompt.py` builds the prompt in two parts: `build_static_system` produces the part that is cached, and `build_dynamic_context` produces the part that is fenced and assembled for each request. Three modules describe the tools. The tool contracts are listed in a fixed order in `tools/registry.py`. The payload schemas for the built-in presentation tools are in `tools/presentation.py`, and the payloads that read tools return are in `serialization.py`.

A deployment contributes two things to this arrangement. It implements `StorefrontBackend`, defined in `backend.py`, and it constructs a `ShoppingAgentConfig`, defined in `config.py`. The remainder of the package is consumed as is. A business whose catalog has options and variants can turn to `docs/backends.md`, which covers mapping such a catalog onto `Product`.